Deciding who gets access, keeping costs predictable, monitoring usage and governing connectors and tools are four needs that Anthropic addresses for company-wide deployments. The matching features are, in order, role-based access controls, group-level spend caps, usage analytics together with OpenTelemetry support, and granular admin controls over connectors and tools. Anthropic's webinar "Deploying Claude Cowork across the Enterprise — with PayPal" groups these as the enterprise features for deploying Claude Cowork.